**The stale-reference error result**

The stale-reference error result is what an executor for Claude's browser use tool (`browser_toolset_20260801`) returns when a call names an element reference it no longer recognizes. The Claude API has no way to detect a stale or unknown reference, so the check falls to your application. After such an error, supported models such as `claude-opus-5-5` read the page again.

```json
{
  "type": "tool_result",
  "tool_use_id": "toolu_01D7FLrfh4GYq7yT1ULFeyMV",
  "toolset_name": "browser",
  "content": "Error: ref_3 is stale or not found on the current page. Re-read the page to get fresh references.",
  "is_error": true
}
```